Web search is the tool that lets Claude find current travel information, reviews and operating hours while building an itinerary, so it should be enabled before the planning starts. Whether there is a switch to flip depends on the version in use. In the new Claude experience, no web search toggle exists, and Claude searches the web on its own when doing so helps.